# Questions and answers on connecting to Zoom Whiteboard MCP

These answers follow the `zoom-mcp/whiteboard` skill in the partner-built Zoom plugin for Claude (GitHub repository anthropics/knowledge-work-plugins). MCP stands for Model Context Protocol.

**When does this skill apply?**
It is preferred for requests that concern Whiteboard MCP in particular, as opposed to Zoom MCP in general. Its subject is the Whiteboard connector bundled with the plugin: how to authenticate, which endpoints exist, how IDs map, and how tools like `list_whiteboards` and `get_a_whiteboard` are used. The skill is marked `user-invocable: false`.

**Which URL should a client connect to?**
Streamable HTTP is the recommended transport, at `https://mcp-us.zoom.us/mcp/whiteboard/streamable`. SSE serves as the fallback, at `https://mcp-us.zoom.us/mcp/whiteboard/sse`.

**My S2S (server-to-server) OAuth app completes `tools/list`. Is it ready?**
Not on that evidence alone. The skill says S2S OAuth can reach the gateway and complete `tools/list`, yet tool execution needs its own validation for that app and its Whiteboard scopes. Until the S2S app is proven to mint and execute with the required Whiteboard scopes, the skill advises starting with user OAuth.

**Which part of a whiteboard link is the `whiteboard_id`?**
Whiteboard links take the form `.../wb/db/<whiteboard_id>/p/<number>`. Use what comes after `/wb/db/`. The numeric value after `/p/` is a page/subresource id, not the whiteboard's ID.